A platform engineer named Aiko runs a script that removes a former intern from a group, and the call fails with status 403. Her error handler prints "forbidden" for every 403 and nothing more, which leaves her guessing at the cause.

The script uses the Claude API's Remove RBAC Group Member endpoint, `DELETE /v1/organizations/rbac_groups/{rbac_group_id}/members/{user_id}`, part of the RBAC Groups API for Claude Enterprise organizations only. Among this endpoint's own error codes, one is paired with HTTP status 403: `sandbox_egress_restricted`. It is delivered as the value of `error.details.error_code` in the response body. Aiko updates the handler to read that field and report `sandbox_egress_restricted` by name when it is present. She does not assume that every failure carries this code, because the endpoint can also return the general HTTP errors and two codes with status 400.